**Worked example: turning one calendar row into a HubSpot post**

A candle shop owner has approved a caption and a Canva image for a summer sale. Claude, running the canva-creator skill from Anthropic's small-business plugin, needs to stage that content-calendar row in HubSpot. The skill's HubSpot Campaign Staging Reference makes one call per row, with this shape:

```
POST /marketing/v3/social/posts
{
  "campaignId": "<campaign_id>",
  "channelId":  "<hubspot_channel_id>",
  "content": {
    "body": "<approved caption text>"
  },
  "scheduledAt": "2026-06-03T10:00:00Z",
  "attachments": [
    {
      "url": "<canva_export_png_url>"
    }
  ],
  "status": "SCHEDULED"
}
```

The approved caption goes into `content.body`, which the reference limits to 2,000 characters. The image goes into `attachments[].url`. That address has to be public, and the reference notes that a Canva export URL works, so the link to the exported PNG is suitable.

For `scheduledAt`, Claude writes an ISO 8601 timestamp that includes a timezone offset. The moment must lie in the future, measured from when the API call is made. The sample above happens to show `10:00:00Z`, but the skill's default is noon local time in the owner's timezone, and Claude picks a different time only if the owner specifies one. The candle shop owner named no time, so this post is set for local noon.

The last field never varies. Claude always sends `status` as `"SCHEDULED"` and never as `"PUBLISHED"`. If the calendar holds five rows, Claude makes five such calls, each staged as scheduled.